How can two sentences tell Claude both what a Skill does and when to trigger it? One pattern is to list the tasks first and then name the cues in a request that signal those tasks. A Skill for PDF work follows it:

```yaml
---
name: pdf-processing
description: Extract text and tables from PDF files, fill forms, merge documents. Use when working with PDF files or when the user mentions PDFs, forms, or document extraction.
---
```

Here the cues are PDF files, forms and document extraction. This block is the YAML frontmatter of an Agent Skill, Claude's modular package of instructions, metadata and optional resources.